A job sent through Message Batches stays ineligible for zero data retention (ZDR) even if its long responses can pause and be continued with a resumption token. The same holds for work that uses message threads on Claude Platform. Pausing and continuing is what the Resumable Messages beta provides, and although that feature qualifies for ZDR, turning it on or leaving it off changes nothing for threads or batches.